A product manager who doesn't write code wants to hand her release checklist to the team's agent, and she worries that this calls for an engineer. Agent Skills, folders that package instructions, scripts, and reference files for agents, are built to avoid that dependency. Anthropic says their simplicity is deliberate, because files are a universal primitive that works with what people already have.

In practice, a skill can be versioned with Git, stored in Google Drive, and shared with a team. Anthropic says this simplicity means skill creation isn't limited to engineers. In its January 22, 2026 article on Agent Skills, it reported that product managers, analysts, and domain experts were already building skills to codify their workflows.